**Q: We're billed through Google Cloud for the Anthropic-managed Claude service. I assume our users' desktop chats go to Google and fall under Google's terms?**

That assumption is wrong for this provider. When Claude Desktop on 3P (Claude Desktop configured for third-party inference) connects to Claude Models on Google Cloud (Anthropic managed), your users' conversations are sent to Anthropic. Anthropic's Commercial Terms of Service govern them, and you can read those at https://www.anthropic.com/legal/commercial-terms.

The confusion comes from the split in roles. The service is the Claude API, which Anthropic operates, while the billing runs through Google Cloud. Google Cloud's Agent Platform (formerly Vertex AI) is the option that Google manages, and it has a separate deployment path.